Anthropic asks search engines to keep shared Claude chats out of their results. The request is respected by the major search engines, though there is no guarantee that each crawler on the internet follows it. A user who shares a chat by public link (Free, Pro, Max, and Ultra plans) gets this standard signal to Google and others on the page, since all shared chat pages include it. It is called a "noindex" instruction.